Searching a company's documents, reading its files and referencing its internal knowledge can be done without uploading anything by hand, over a connection that persists and updates automatically. Anthropic describes this result in its guide "Skills explained" as what follows from connecting Claude to a company's Google Drive. The connection in that example is made via MCP, the Model Context Protocol, an open standard for linking AI assistants to the systems where data lives.